**Q: We choose the size of our year-end bonus ourselves, so it's discretionary and stays out of the overtime rate. Would the claude-for-legal wage-hour-qa skill agree?**

Not on that fact alone. The wage-hour-qa skill in Anthropic's employment-legal plugin calls true discretionary bonuses under 29 U.S.C. §207(e)(3) a narrow category. It says both the fact of payment and the amount must be within the employer's sole discretion, determined at or near the end of the period. Controlling the amount satisfies only part of that test.

The distinction matters because discretionary bonuses are among the exclusions from the Fair Labor Standards Act regular rate, the figure used to compute overtime. The skill treats most bonuses a reasonable employee would expect as a matter of course as non-discretionary and includes them in the rate.